Before building any interface, the developer of a real-estate listing writer simply wants to type to his agent and read its replies. He also worries that closing the conversation window will end the agent's work.

The `ant` CLI includes a terminal chat view for Claude Managed Agents sessions. With his self-hosted server as the target and a session ID saved in `SESSION_ID`, he runs:

```bash
ant beta:sessions connect "$SESSION_ID"
```

The chat view opens, and he sends messages from it. Pressing Ctrl+C leaves the chat only; the session keeps running.

This command needs an interactive terminal. Where none exists, `ant beta:sessions:events send` sends a message and `ant beta:sessions:events list` reads the reply.